**I exported `TRACEPARENT` and opened Claude Code interactively, expecting its spans under my trace. It started a separate trace instead. I thought it always honored that variable?**

Only some sessions do. Interactive Claude Code sessions deliberately ignore an inbound `TRACEPARENT`, so they don't accidentally pick up ambient values from CI or container environments.

Agent SDK sessions and non-interactive sessions started with `claude -p` behave the way you expected. In Claude Code's beta tracing, they read `TRACEPARENT` and `TRACESTATE` from their own environment when starting each interaction span. A process that embeds Claude Code can pass its active W3C trace context into the subprocess, and `claude_code.interaction`, normally the root span for a turn, becomes a child of the caller's span in the distributed trace.